**MCP servers and custom tools as a route to the web**

An MCP server or a custom tool can supply web access to an agent in self-hosted Claude Managed Agents when the `web_search` or `web_fetch` tool isn't offered by the server's inference provider, the service that answers its model calls. This works because three kinds of tools carry no provider restriction: custom tools, MCP tools, and the tools that your workers run. All of them are available whether `inference.provider` is `anthropic`, `bedrock`, `vertex`, `foundry`, or `gateway`.